**Choosing deferred or upfront MCP tools in Claude Code**

On-demand loading of MCP tools is what Claude Code does when you configure nothing, and explicitly requesting it gives the same result. Three setups fall back to upfront loading either way: Azure-hosted Microsoft Foundry deployments, Google Cloud Agent Platform models older than Claude Opus 4.5, Sonnet 4.5, and Haiku 4.5, and models that predate Opus 4 and Sonnet 4. To put every tool definition in context on any setup, switch deferral off. The control is the environment variable `ENABLE_TOOL_SEARCH`, where `true` or no value defers and `false` loads everything upfront.